A permission error on a Microsoft 365 request in Claude can come from timing: the organization's approval may predate a permission that Anthropic added later, and requests relying on that newer permission fail. The people to contact are an Owner or your Microsoft administrator, who need the steps for approving permissions added to the Microsoft 365 connector.